Every Monday morning, every quarter close, every Friday at five: these are the recurring schedules that Anthropic's product guide uses to show how repeated work can be handled in Claude Cowork. The task only needs to be saved one time, after which it runs on the chosen cadence or on demand when the user wants it. This Claude Cowork capability is called scheduled tasks.